**Is the tunnel lost if the ID is left out when leaving chart 1.x?**

No. On a re-run, the setup component of the Anthropic MCP tunnel Helm chart picks up the tunnel ID saved in the `mcp-tunnel` Secret. Recording the ID explicitly is still worthwhile so that `values.yaml` reflects reality. The upgrade also involves a Console edit: the Workload Identity Federation rule's scope goes from `org:manage_tunnels` to `workspace:manage_tunnels`. In the values file, ahead of the upgrade, remove `api.wif.tunnelId` and place its `tnl_...` value in the key that chart 2.0.0 uses, `tunnel.id`. Claude Platform offers MCP tunnels as a research preview.